A deployment scheduled for 6:00 each morning is rate-limited on Tuesday while trying to create its session. Claude Managed Agents (beta) records the failure at once, makes no retry, and leaves the next scheduled attempt for Wednesday at 6:00. Had the session started and then met rate limits on its underlying API calls, the session would have handled those itself. Because the limit blocked session creation for the scheduled deployment, Tuesday's deployment run carries the error type `session_rate_limited_error`.